The suggested campaign-brief prompt for Claude Cowork, from Claude Academy's "Build a campaign brief" use case, is meant to be copied into Claude with a working folder that holds the strategy notes, brief template, and brand guidelines:

"Turn the strategy notes into a formatted campaign brief: objective, audience, key message, channel plan, timeline, and success metrics. Then build a short deck from the brief to walk the team through at kickoff. Keep the voice consistent with our brand guidelines."